`asyncio.Semaphore` is one way, in Python, to bound concurrency in an eval runner for a Claude app. The runner, which sends test inputs through the app and grades the outputs, should execute its cases concurrently while limiting how many requests are in flight at once. The bound is set near the account's rate limit. Run this way, a full pass finishes in minutes rather than hours.